**The dream object: type, ID and timestamps**

A dream object in the Claude API describes an asynchronous job that reorganizes a memory store from past sessions; the beta endpoint `POST /v1/dreams` returns one. It has `type: "dream"` and an `id` of the form `drm_...`. Its three timestamps use RFC 3339. `created_at` is the creation time, and lists of dreams are sorted by it, newest first. `ended_at` is `null` while the dream is `pending` or `running`. `archived_at` is `null` if the dream hasn't been archived.

```json
{
  "type": "dream",
  "id": "drm_...",
  "ended_at": null,
  "archived_at": null
}
```

Other fields are omitted from this excerpt.